**The 95% rule in the Python SDK's publish job**

Ninety-five percent is the point at which the publish job of the Claude Agent SDK for Python stops a release. When the new files would push the project's total size past that share, the release is refused and nothing has yet been uploaded. The share is measured against 150 GiB, the total size that PyPI allows the `claude-agent-sdk` project since pypi/support#12262 raised the earlier cap of 50 GiB.